The owner of a two-person online shop was checking, in May 2025, whether the services she already used could be hooked up to her AI assistant on day one. Anthropic's launch list for Claude's Integrations, its feature for connecting apps and tools to Claude, answered that.

At the May 1, 2025 launch, users could choose from Integrations for 10 popular services: Atlassian's Jira and Confluence, Zapier, Cloudflare, Intercom, Asana, Square, Sentry, PayPal, Linear and Plaid. If her shop ran on Square, PayPal and Asana, all three were on that list. If it ran on Stripe, that company was not among the first 10. Anthropic said that more Integrations would follow from companies like Stripe, GitLab and Box.